**Annotated listing: one Claude user profile, from request to response**

A user profile lets Anthropic tell one end customer's Claude API traffic apart from everyone else's. The call below, in the Anthropic Python SDK, registers a company that buys API access from you, which is why `access_type` is `passthrough`. For a customer who uses your product, omit `access_type` and the profile is an `application` profile.

```python
client = anthropic.Anthropic()

profile = client.user_profiles.create(
    access_type="passthrough",
    external_user_details={"reference_id": "cust-8f2a1c", "country": "US"},
)

print(profile.id)
```

Notes on what this example returns:

1. **`id`**, such as `uprof_011CZkZCu8hGbp5mYRQgUmz9`. Write it to the customer record. Every service instance then reads it from that record and none creates a profile of its own.
2. **Values you sent.** `access_type`, `reference_id` and `country` come back unchanged.
3. **Values you skipped.** `name`, `entity_type`, `onboarded_at`, `account_status`, `name_hash` and `email_hash` are `null`, and `metadata` is `{}`.
4. **`programs`**, here `{"cyber": null}`. It holds the customer's status in each Anthropic program that the API reports, the Cyber Verification Program being one. Attribution does not use it.
5. **`enforcement_status` and `enforcement_actions`**, here `"unrestricted"` and `[]`. They describe restrictions or bans that Anthropic has open on the profile.

Items 4 and 5 are set by Anthropic, so a create request leaves those three fields out.

Running this call in a loop over a large customer table needs preparation. An organization may hold any number of profiles, but creation is rate limited, and going over the limit returns a `429` with a `retry-after` header. Ask your Anthropic account team to raise the limit before a bulk registration.